Say one Claude Enterprise MCP tunnel stack is already serving traffic through Argo CD, and you want to deploy another install. To leave the first stack running, don't reuse its Application for the new one, because that replaces the live stack. What the new install needs is its own Argo CD Application, named with the install's name and targeting the namespace of that name as its destination.